To catch problems caused by model and usage drift, an auto-eval (automated evaluation) pipeline flags issues, backed by regular testing on real and edge-case scenarios. To keep each tool within bounds and on task, structured prompting surrounds it. To remind students what the AI's role is, that it can be inaccurate and that they should take a break, messages appear regularly in the chat. Keanon O'Keefe listed these as the protections that the K-12 platform MagicSchool runs in addition to its moderation layer.